A command started by a plugin hook on an SSH host is not held to the organization's file and network policy in a Claude Desktop remote session. Administrators who expect that policy to cover hooks copied from the device should know which controls fall away for such a command. Permission rules are among them, together with the settings `allowedEgressHosts`, `blockReadsOutsideWorkingDirectories`, and `allowedWorkspaceFolders`.